The reader app at a radio network freezes whenever a producer opens a claude.ai chat that has grown for a whole broadcast season. The app loads every message at once, and the developer's planned fix is to remember the last message ID and ask for "everything after that."

Paging is built into the Compliance API's Get chat messages endpoint, which serves Claude Enterprise organizations holding a Compliance Access Key with `read:compliance_user_data`. It accepts `limit`, `after_id` and `before_id`, and the response closes with `has_more`, `first_id` and `last_id`. The app should keep those returned cursors rather than a message ID: in Anthropic's example response, `last_id` is the encoded string `eyJtc2dfdXVpZCI6ICJhNGUwYjE3Mi0uLi4ifQ==`, unlike the `claude_chat_msg_...` IDs on messages.

```bash
curl --fail-with-body -sS -G \
  "https://api.anthropic.com/v1/compliance/apps/chats/$CHAT_ID/messages" \
  -H "x-api-key: $ANTHROPIC_COMPLIANCE_ACCESS_KEY" \
  -H "anthropic-version: 2026-10-21" \
  --data-urlencode "limit=100" \
  --data-urlencode "after_id=$LAST_ID"
```